**Base64 PDFs and when to move past them**

A base64-encoded PDF travels inside the Messages API request itself, as part of the payload sent to Claude. That suits a file on your local system or one without a URL. If the same PDF will be used repeatedly, or you want to avoid encoding overhead, upload it with the Files API and reference it by `file_id`. Platform support matters: Amazon Bedrock and Google-managed Claude Models on Google Cloud take base64 only, and `file_id` on Microsoft Foundry needs a Hosted on Anthropic deployment.